In a warehouse-robot log viewer, Claude asks to see the tail of a long file and the developer's handler returns nothing. The request ended its range with -1, and the handler passed the two numbers straight into a zero-based slice.

The fix comes from how `view_range` is defined in the Claude API's text editor tool (`str_replace_based_edit_tool`). This optional parameter of the `view` command is an array of two integers: the start line and the end line. Lines are counted from 1, and an end value of -1 means read to the end of the file. This `input` asks for line 200 onward:

```json
{"command": "view", "path": "robot.log", "view_range": [200, -1]}
```

The handler, which runs in the developer's application, has to convert from 1-indexed numbers and treat -1 as the end of the file. The parameter applies only to files and does not apply when `path` names a directory.